Months ago Amara, a data analyst, set up Claude Code on her MacBook by pasting the one-line `curl` command. Now she wants it gone. That command created a native installation of Claude Code, and on macOS, Linux, or WSL it is uninstalled by deleting the binary and the version files:

```bash
rm -f ~/.local/bin/claude
rm -rf ~/.local/share/claude
```

The installer also added a `PATH` entry, which she can remove by hand. Amara opens her shell startup files, such as `~/.zshrc`, and looks for this comment:

```text
# Added by Claude Code's installer
```

In every file where it appears, she deletes the comment together with the `PATH` line beneath it. If `claude` still starts afterward, a second installation or an old shell alias is the likely reason.